**A shared network namespace in the tunnel stack**

Sharing one network namespace lets a container address the MCP tunnel proxy as though it were local. The reference compose file for Claude Platform MCP tunnels (research preview) uses this so that `http://localhost:8080` lands on `mcp-proxy`. The setting responsible is `network_mode: "service:mcp-proxy"`. The service that carries it also takes `TUNNEL_TOKEN` from the environment and runs the command shown here. Its name is `cloudflared`.

```yaml
command: tunnel --no-autoupdate run --url http://localhost:8080
```